In the Python SDK, `client.beta.organization.spend_limits.effective.list(limit=20)` wraps `GET /v1/organizations/spend_limits/effective` from the Claude Enterprise Spend Limits API. The Enterprise Admin API key must have the `read:spend_limits` scope. The loop below keeps user-scoped rows and prints each member's ID, spend so far and limit, substituting "unlimited" when `amount` is null.

```python
client = anthropic.Anthropic()

effective_limits = client.beta.organization.spend_limits.effective.list(limit=20)

for effective_limit in effective_limits:
    scope = effective_limit.scope
    if scope.type == "user":
        amount = effective_limit.amount or "unlimited"
        print(f"{scope.user_id}: {effective_limit.period_to_date_spend} of {amount}")
```